**Decision guide: choosing a Zoom authentication method**

The Zoom plugin is a partner-built Claude plugin for planning, building and debugging Zoom integrations, kept at `partner-built/zoom-plugin` in Anthropic's knowledge-work-plugins GitHub repository. The authentication reference in its general skill names three ways to authenticate with Zoom APIs and SDKs. The choice among them depends on the use case.

**Does the app act on behalf of a user?** Choose OAuth 2.0, the method for user-authorized access. A person takes part in this flow. They click "Connect with Zoom", are redirected to Zoom's authorization URL, and grant permission. Zoom then redirects back with an auth code, which the app exchanges for an access token and uses to call APIs.

**Does the work run on a server with no user interaction?** Choose Server-to-Server OAuth, the method for server-side automation. The server requests a token directly, naming an account ID and the `account_credentials` grant type:

```bash
curl -X POST "https://zoom.us/oauth/token?grant_type=account_credentials&account_id={accountId}" \
  -H "Authorization: Basic {base64(clientId:clientSecret)}"
```

The `Authorization` header carries the client ID and client secret, joined by a colon and Base64-encoded.

**Is the app authenticating the Meeting SDK or the Video SDK?** Choose SDK JWT, a signature in the form of a JSON Web Token. The plugin's reference recommends generating these signatures server-side and states the rule as "Never expose secrets in client code".